**The `thinking` field in the Claude API**

The `thinking` field is where a Claude API request configures thinking, the feature that lets Claude reason through a problem before it answers. A value in this field does not have one universal meaning: what it does depends on the Claude model that receives the request. Two models can therefore handle the same `thinking` value in different ways. Thinking is a stable feature, and the models that support it include `claude-opus-5-5`, `claude-sonnet-4-6` and `claude-haiku-4-5-20251001`.